**I assumed I could run `./scripts/test` in anthropic-sdk-go straight away with nothing else running. Is that all it takes?**

Not for most of the tests. The CONTRIBUTING.md of anthropics/anthropic-sdk-go says that most tests require you to set up a mock server against the OpenAPI spec, the specification that describes the API. The mock server it links to is steady, at github.com/dgellow/steady.

The repository has a script for each step. Set up the mock server with:

```sh
$ ./scripts/mock
```

Then run the tests for the Anthropic SDK for Go with:

```sh
$ ./scripts/test
```